An EFS mark, the flag by which a platform declares a user profile eligible for Enterprise Frontier Safeguards (EFS), covers only the customer it was set for. The marked user profile must therefore not be reused for a different customer. The profile is also meant to stay stable. A customer's user profile shouldn't change, and when a change is needed, the platform shouldn't make more than one in any 30-day period.